Claude's vision capability lets Claude analyze images that a user supplies. It is reachable in three places. In claude.ai, an image is uploaded the same way as a file, or dragged and dropped straight into the chat window. In the Playground, which is part of the Claude Console, images can be added directly to any **User** message block. From application code, images travel to Claude inside an API request.